Models, model logic, scenarios, variables and variance analysis each have a tool named after them in one Claude marketplace plugin: `abacum_get_models`, `abacum_get_model_logic`, `abacum_get_scenarios`, `abacum_get_variables` and `abacum_get_variance_analysis`. Spaces and space tables give their names to three more, which are `abacum_list_spaces`, `abacum_list_space_tables` and `abacum_get_space_table`. Both groups come from the tool list of the Abacum plugin for Claude.